`--debug` combined with a `beta:` command exposes the beta header that the `ant` CLI chose. In this command-line tool for the Claude API, commands in the `beta:` namespace send the appropriate `anthropic-beta` header for their resource automatically, so it never appears in what was typed. Tracing the agents listing brings it into view:

```bash
ant --debug beta:agents list
```

The stderr output includes `Anthropic-Beta: managed-agents-2026-04-01`. The `--beta <header>` flag is meant only for overriding that default.